"Duplicate project," in the menu next to a project's name in standalone Claude Design, is the way to bring a project to Claude while its owner is away. Only the owner can move the original on its own, and it can't be given to someone else. Anyone who can open the project can duplicate it and move the copy, which they own and need to share again in Claude. The copy has to be made before the original moves, because a moved project can't be duplicated in the standalone version.